**Is there a quick way to prove that our Claude for Government settings are actually getting through to Claude Desktop? I signed in fine, but I'd like something I can see.**

Use a banner as your test. On the Config page of the Claude for Government web portal, set a short Claude Desktop banner. The banner setting is under Appearance, where you turn it on and enter its text.

Then sign in to Claude Desktop on the test machine. The banner should appear in the app after sign-in, which is the point when your agency's settings arrive. Seeing your text there shows that the settings are reaching the app.